Prompt, tool call, and file frames are the Inference hooks requests (Claude Enterprise only) that Anthropic sends to an AI security server, each at its own moment:

- **Prompt frame:** once per governed inference request, before inference starts.
- **Tool call frame:** when a model response contains tool calls, before any of them runs, and only with **Validate tool calls** on.
- **File frame:** for a file that a file check covers, before the file is stored, and only with **Check files** on.

For all three, Anthropic waits until the server responds or the verdict timeout elapses.